**Q: Once kids are sorted into below, at and above groups, can the groups change mid-lesson? And how would I know to move someone?**

They can change. For science lessons, Anthropic's `k12-lesson-differentiation` skill requires flexible-grouping language that ties tier assignments to that particular lesson's evidence and keeps them revisable during the lesson based on the formative check. This language appears as a compact callout box in the lesson header. The formative check supplies your evidence. It must be a concrete mid-lesson or end-of-lesson prompt, such as an exit ticket or a CER check (a check of a student's claim-and-evidence explanation). "Circulate and observe" does not qualify. The check is written inline in the phase where it occurs.